Some organizations authenticate staff through Entra ID, Okta, Ping or another third-party identity provider and prefer not to create Google identities for them. Claude Desktop on 3P can still reach Google Cloud's Agent Platform (formerly Vertex AI) for those users: they enter their corporate identity in the app, which performs PKCE against the identity provider and trades the ID token at Google STS. Nothing has to be prepared on devices, and audit logging stays per user through a workforce-pool principal. This is in-app Workforce Identity sign-in, configured with `inferenceVertexWorkforce*` keys.